List organizations is the Compliance API capability that enumerates, with a single key, the organizations linked beneath a Claude Enterprise parent organization. Those linked organizations may be claude.ai or Claude Console organizations, for example one for production and another for staging. Identity, SSO, and SCIM are common to all of them, whereas billing, members, projects, and API keys belong to each organization separately.